**Q: I heard Asana has AI agents that sit in projects with you. What are they called, and where does Claude come in?**

A: They are called AI Teammates. Asana built them as agents that work alongside people in Asana projects, take on tasks and draft deliverables. The link to Claude is Claude Managed Agents, Anthropic's suite of APIs for building and deploying production-grade agents, which handles secure sandboxing, authentication and tool execution for the customer. According to Anthropic's September 28, 2026 post, the Asana team used Managed Agents to add advanced features faster than it could have otherwise.